**Q: An outside contributor opened a PR from their fork. If I tag Claude on it, its commits go onto the contributor's branch, right?**

They do not. First, Claude Code Action works on a pull request from a fork only when `allow_fork_prs` is set to `true`. Once that is enabled, the branch Claude pushes to is a `pr-N` branch in your own repository, and the fork's branch is not updated. The contributor's copy stays as it was, while Claude's commits sit on your side. The documentation attaches a warning to this setup: keep that `pr-N` branch out of CI that holds secrets.